**On-call handover: notices, deadlines and a pending bucket change**

You are taking over review duty for a workspace enrolled in Enterprise Frontier Safeguards (beta). A Safety Case is Anthropic's request to investigate a set of messages, and a Safety Notice is a message from Anthropic about such cases or about the organization. The infrastructure team wants to replace the workspace's Case bucket this week.

**Reading a notice.** Each notice file has `schema_version`, `id` (prefix `rvn_`, also the file's name), `case_ids`, `kind.type`, `created_at`, `message`, and `respond_by`. When `case_ids` is empty, the subject is the organization as a whole, so there is no case to look up. The `message` stops at 2,000 characters and contains no quotation from a Transcript, the copy of a prompt and Claude's response.

**Routing by `kind.type`.**

| Value | Action |
| --- | --- |
| `response_requested` | Write the Safety Case's response file, the JSON report of the team's findings. |
| `question` | Contact the Anthropic account team. |
| `warning` | Read the warning's text in `message`. |

**Deadlines.** Track 7 calendar days from each Safety Case's `created_at`. A notice's `respond_by` shows when Anthropic asks for an answer, and it may be `null`, but it never pushes that limit back.

**The bucket change.** Hold it until every open Safety Case in the workspace has a response and has closed. The same rule covers changing or removing the workspace's safety data bucket. Acting earlier risks Anthropic not reading a response file.

**Before writing a response.** Validate the file yourself, since Anthropic gives no notice of an invalid one. You can overwrite it only until Anthropic reads a valid version, which then becomes final.